The primary target is what the analyzer is pointed at in each round of an eval hill-climb, the loop that improves a Claude-powered app by running an eval, reading failures and changing the code. It is set by the goal that the user picks before the loop starts. That same goal fixes the metric in which the stopping condition is phrased. Under a latency goal, for example, every round's analysis is aimed at latency, and the rule for ending the climb is stated against latency as well.